**Dispatch defaults after agent view relaunches (Claude Code v2.1.274)**

Dispatch defaults are flags you open Claude Code's agent view (research preview) with so that dispatched sessions start with them: `--model`, `--effort`, `--permission-mode`, `--allow-dangerously-skip-permissions`, and `--agent`. After an auto-update, an agent view you've been away from for about an hour can relaunch itself onto the new build. Version v2.1.274 made the relaunched view keep all five. Earlier, it kept only `--cwd` and configuration flags such as `--settings` and `--mcp-config`, so sessions dispatched afterward started without those defaults.